Can a single Claude API credential cover more than one workspace? The tokens from CLI sign-in, Workload Identity Federation and App Attest cannot, since each of them is issued for exactly one workspace in the organization. Only the remaining method of the four is able to span several workspaces, and it can also be limited to just one. That method is the Developer API key, which the Claude Console labels simply "API key".